A busy contracts manager has two requests for Anthropic's commercial-legal plugin from the claude-for-legal repository. He no longer wants to approve which skills will run before each review, and he wants salespeople who triage their own NDAs to be told what to do next.

Both are settings in the plugin's practice profile, which every skill reads first. Under Review preferences, `confirm_routing: true` makes the reviewer confirm its routing decision (which skills will run, which exhibits attach to which skill) before starting. Setting it to false skips that confirmation and proceeds automatically. Under NDA triage preferences, `closing_action` holds the instruction appended to every NDA triage output. He edits the two lines in their sections of `~/.claude/plugins/config/claude-for-legal/commercial-legal/CLAUDE.md`:

```
confirm_routing: false
closing_action: "Forward this output and the NDA to your contracts manager."
```